**The `form-generation` SKILL.md file is still in the legal-clinic folder of claude-for-legal, so users can still run it, right?**

No. The file `legal-clinic/skills/form-generation/SKILL.md` remains in Anthropic's GitHub repository anthropics/claude-for-legal, but the skill is deprecated and is kept only as a redirect for migration to `/draft`. Its frontmatter, the metadata block at the top of the file, marks it as not invocable by users:

```yaml
name: form-generation
user-invocable: false
```

The description in that same block ends with the sentence "Kept as a redirect for migration." The skill's work now belongs to the draft skill of the legal-clinic plugin (Claude for Law School Clinics), which handles practice-area document generation, including form population. Anyone who lands on the old file is pointed to `/draft [document type]`.